The Usage page belongs to Organization settings in a Claude Enterprise account. It displays members' spend next to their spend limits, so an admin can compare the two in one place. Its location differs from that of the dashboard, spend report, smart reports, surveys, and Analytics chat, which are all found in Analytics.